**Client-hosted tasks are removed**

Client-hosted tasks were Model Context Protocol tasks that a client hosted for elicitation and sampling. SEP-1686 permitted them, partly to avoid coupling tasks to tool calls. SEP-2663 (created 2026-04-27) removes them to comply with SEP-2260, which makes any unsolicited server-to-client request invalid. Under client hosting, every polling request from server to client would be unsolicited by definition. SEP-2663 records the accepted design, and the current MCP specification is authoritative for later changes.